**Capitalizing Python names is not enough in Go**

Someone who knows the Python or TypeScript calls for Claude Managed Agents (beta) might guess the Go names by capitalizing them. That works for `update` and `list`, which become `Update` and `List`, but it fails for the most common actions. Creating something, fetching it and streaming events each have their own Go word: `New`, `Get` and `StreamEvents`. On credentials, `mcp_oauth_validate` turns into `McpOauthValidate`. All of these hang off `client.Beta.*`.

```go
client.Beta.Agents.Get   // Python/TypeScript: client.beta.agents.retrieve
client.Beta.Sessions.New // Python/TypeScript: client.beta.sessions.create
```